**Q: My build step produces `dist/sales-toolkit.zip`. How do I publish that as the next version of our existing plugin from Python?**

Open the archive in binary mode and pass it to `client.organization.plugins.versions.create` in the Anthropic Python SDK:

```python
client = anthropic.Anthropic()

with open("dist/sales-toolkit.zip", "rb") as archive:
    version = client.organization.plugins.versions.create(
        "plugin_01Hq3vX8kZcN2mB7pR4tY9wL",
        files=[archive],
        release_notes="Adds the call-prep command.",
    )

print(f"id: {version.id}")
print(f"manifest_version: {version.manifest_version}")
```

The plugin ID comes first, and `files` takes a list even for a single zip. The release notes appear in claude.ai's version history. This call uses the Plugins API for Claude Enterprise organizations and needs an Enterprise Admin API key with `write:plugins`. The plugin must be organization-owned and in a `manual` marketplace, and the manifest's `name` must match the plugin's `name`.